An executive assistant took notes at a compensation committee meeting attended by directors, the CFO and an outside lawyer. He needs to know which details belong at the top of the formal record.

In the standard structure of the board-minutes skill, found in the corporate-legal plugin of Anthropic's claude-for-legal repository, the opening records four things. It names the chair who called the meeting to order and the time. It states whether proper notice was given or waived, with the waiver attached as an exhibit if applicable. It confirms quorum in the form "N of M directors present." It names the secretary.

Attendees follow in three groups: directors present, directors absent if any, and "also present." The last group covers management, outside counsel and guests, each with a role. The CFO and the outside lawyer go there, apart from the directors.